**My agent makes lots of tool calls and may outgrow its context window. I want a Claude Mythos model on Microsoft Foundry with automatic compaction. Where do I look?**

Look at Microsoft Foundry (hosted on Anthropic). It lists Claude Mythos 5.2, Claude Mythos 5.1 and Claude Mythos 5 for threshold compaction, along with Claude Fable 5.2, Claude Fable 5.1 and Claude Fable 5. Support is in beta through the Messages API. Microsoft Foundry (hosted on Azure) lists no Fable or Mythos model for this feature.

Threshold compaction suits that kind of task: it summarizes older context automatically once input tokens reach your trigger. Send the `compact-2026-01-12` beta header and add a `compact_20260112` edit in `context_management.edits`.